An instructional coach is preparing a staff meeting about AI tools. She expects a veteran teacher to ask what thinking lies behind the easier and harder versions of a lesson, and whether it rests on any recognized approach to teaching.

For the `k12-lesson-differentiation` skill, included with Claude for Teachers, the skill's own instructions give the answer. They say it adapts an existing K-12 lesson for below, at and above grade-level proficiency "using research-based differentiation principles (Tomlinson framework + subject-specific access design)."

The basis has two parts. The Tomlinson framework is the named differentiation framework, and subject-specific access design is added to it. The subject-specific side shows in how the skill is organized: math, ELA, science and social studies each have a reference file that carries pedagogy, and Claude is required to load the one matching the lesson.